A wedding-planning service created its vendor-outreach agent twice by mistake. The developer wants to remove the duplicate, and first to check which copy has the longer edit history.

In Claude Managed Agents (beta), the history comes from `client.beta.agents.versions.list`, which lists an agent's versions (Go: `client.Beta.Agents.Versions.List`). Removal works differently than she may expect, because agents have no delete method. The full set is:

| Python / TypeScript | Go |
| --- | --- |
| `agents.create` | `Agents.New` |
| `agents.retrieve` | `Agents.Get` |
| `agents.update` | `Agents.Update` |
| `agents.list` | `Agents.List` |
| `agents.archive` | `Agents.Archive` |

These hang off `client.beta` in Python and TypeScript and `client.Beta` in Go. The duplicate is retired with `archive`. Archiving is permanent: the agent becomes read-only, new sessions cannot reference it, and no unarchive exists. She should confirm the agent ID before making the call.